A library catalog kiosk has a handler that reads the first function call in Claude's reply, runs it and returns one result. When a visitor asks about three books together, the reply may hold several calls, and the handler would overlook all but one.

This is parallel tool use: a single Claude API response can call several tools at once, each in its own `tool_use` block. A developer who wants to keep the simple handler can ask for at most one tool call in each turn through the `tool_choice` parameter. In the Python SDK, with the kiosk's tool definitions in `tools` and the conversation in `messages`:

```python
response = client.messages.create(
    model="claude-opus-5-6",
    max_tokens=1024,
    tools=tools,
    tool_choice={"type": "auto", "disable_parallel_tool_use": True},
    messages=messages,
)
```

The setting is part of the request, so the kiosk includes it again in the follow-up request that returns the tool result.